The idle policy of the MongoDB cookbook's self-hosted sandbox for Claude Managed Agents is the SDK default. Each per-session container exits 60 seconds after a `session.status_idle` event carrying `stop_reason: end_turn`, and any other event resets that clock. Since the container was started with `--rm`, Docker removes it once it exits. The per-session volume is left in place, ready for the next message in the same session.